An application deployed across several clouds may need a model that takes `role: "system"` entries mid-conversation everywhere it runs. Consider these targets for the Messages API: Microsoft Foundry under both Azure and Anthropic hosting, Claude Models on Google Cloud (Google managed), Claude Platform on AWS, and Amazon Bedrock (bedrock-runtime) through InvokeModel only. Six models are listed for mid-conversation system messages on every one of them: Claude Haiku 5.5, Claude Sonnet 5.5, Claude Sonnet 5.6, Claude Opus 4.8, Claude Opus 5 and Claude Opus 5.5.